Despite its name, Beauty Salon CRM by MakeBox is not a CRM (customer relationship management system) by itself. The plugin, found in the Claude marketplace, operates on a CRM that is connected through MakeBox. Two choices are named for that CRM: MakeBox CRM, or the salon's own GoHighLevel. Either way, the connection runs through MakeBox.